**A 400 on replay that has nothing to do with edited history**

Replaying an older model's request can fail before any `thinking` block is compared with its conversation. Causes include non-default sampling values (`temperature`, `top_p`, `top_k`), a last message that is an assistant prefill, `tool_choice` forced to `any` or `tool`, and a `thinking.type` of `enabled` or `disabled`. Claude Fable 5.2 rejects all of these ahead of its preserved-thinking check, so they should be listed and converted first. Prefills are left as they are by the drop-block probe, the replay script used for measuring, which shows their 400 under "not evaluated".